A data consultancy runs its own workers for spreadsheet-cleaning agents on self-hosted Claude Managed Agents. For convenience, the worker's startup exports the server API key as an environment variable, and the workers isolate code with the `srt` sandboxing script. Both choices could have exposed secrets, and both can be fixed before upgrading.

A server API key held in a worker's environment variable is readable by agents. The order of repair matters: take the key out of the worker, then replace it by the same procedure used for the sample server API key, and replace the environment keys too.

With the `srt` script, code in the sandbox could read the environment key. Redo the setup of the script and its policy using the documentation in the new release's archive, and replace the environment key only afterward.